When a deck or screen from Claude is well made but doesn't resemble the company that asked for it, the reason can be that Claude has never seen the brand. Working from a prompt alone, Claude applies its own defaults. What's missing is a design system, the written record of a company's design decisions that gives Claude the brand's colors and type. Pro, Max, Ultra, Team and Enterprise plans have it in beta, while the Free plan doesn't have it.